A 21% accuracy gain on legal tasks, measured against general-purpose AI tools that lack legal workflow structuring, and a 14% drop in spending on outside counsel both came out of the same structured survey of more than 100 active customers. Those customers were users of GC AI, the in-house legal platform built on Claude, and Anthropic's case study on the company reports both percentages.